Getting clinics out of manual chart review and back to patients sooner is the outcome that one healthcare AI company links to building faster with Claude. Its chief executive says Claude "lets us punch way above our weight in healthcare AI," and lists a clinical extraction engine that Claude powers, shorter implementation timelines and dev-level capabilities for the go-to-market (GTM) team. That executive is Zach Rosen, CEO and Co-Founder of Brellium, whose testimonial appears on Anthropic's Claude healthcare solutions page.